**Allow Claude Code to sign in with the browser instead of the Entra broker** is an Enterprise Admin Console switch that matters when the in-app sign-in flow to the organization's cloud provider is `broker`. Claude Code in the terminal can't use the OS identity broker. On Claude Code versions that have the organization's in-app sign-in, leaving the switch off with the `broker` flow means the developer's own credentials sign model requests. As long as **Credential kind** keeps its value, no other console setting lets those credentials sign model requests.